**What the international-expansion skill does and what it leaves to others**

The international-expansion skill in the employment-legal plugin (Anthropic's claude-for-legal repository) sets several explicit limits on itself. Each limit is paired with a person or mechanism that takes over.

**Functions.** Legal, Finance and HR keep their roles. The skill contributes a map of the terrain, questions drafted for each stakeholder, a briefing request that leads outside counsel through the country-specific issues, and a tracker that carries the project across sessions.

**Local law.** No country-specific employment law is stored in the skill. Its reason is that the substantive rules change frequently and differ by role, headcount and industry. In place of a stored reference table, every country is routed through an outside-counsel briefing.

**The structure decision.** A company can hire abroad through an EOR (employer of record) or set up its own legal entity. Step 2 tells Claude not to choose between them. The CFO and tax counsel make that choice, and Claude's assigned output is a structured framing document with enough precision to let them do so.

**Figures.** Claude is instructed not to hardcode headcount break-even points, EOR markup ranges, setup costs or timelines, since these depend on the country and the provider. Questions about them go to tax/finance and to the EOR provider.

**Invocation.** The skill is not a command that users run directly. Its frontmatter, the header of the skill file, sets `user-invocable: false`, and it is loaded by two commands, /expansion-kickoff and /expansion-update.